**Send every declared header, and overwrite on each request**

A proxy that declares three header lines by ending the `anthropic-allowed-org-ids` value with `;n=3` has to put all three on each request to Claude; no declared slot may be left off. The injection rule should also replace the headers every time, because an "add only if absent" rule is the wrong setting. Both rules govern split allowlists in Tenant Restrictions, the network-level access control available to Enterprise plans and Console organizations.